The ROI (return on investment) framework recommended in Anthropic's Enterprise AI Transformation Guide is meant to capture the value of AI beyond simple cost savings. On its financial side, it tracks two things. One is hard savings from reduced headcount needs, vendor costs or operational expenses. The other is productivity gains, which are measured in time saved and output increased.